A graduate student keeps getting referee comments that fault her software tool for revealing no new biology, which was never its purpose. The Optimization Function Selection skill in Anthropic's bio-research plugin speaks to this kind of conflict. Its first key principle is "Value Is in the Eye of a Belief System," with the instruction "Make yours explicit." Its second is "Lead with Your Metric," with the warning "Don't assume others share your framework." The skill traces many disputes between authors and referees, or between trainees and PIs (principal investigators), to a misunderstanding about which category a project falls under. For her next talk, the student could open within the first 2 slides with the skill's technology frame: "We're developing a technology that will enable [critical experiment X] for [community Y]."